Back from leave, a privacy lawyer finds a folder of assessments and vendor reviews that colleagues saved in her absence. She wants to know which approvals the public policy fails to reflect, without reviewing older files again.

Running `/privacy-legal:policy-monitor` with no argument starts sweep mode of the policy-monitor skill, part of the privacy-legal plugin in Anthropic's anthropics/claude-for-legal repository. The skill tells Claude to read the outputs folder path, policy document and last sweep date from `~/.claude/plugins/config/claude-for-legal/privacy-legal/CLAUDE.md`, then scan the outputs folder for files added since that date. Claude is to extract the approved practices from each output and diff them against current policy commitments. For each gap, it is to quote the current policy, describe the gap and draft suggested language. The final step updates the Last policy sweep date in the same file, which sets the starting point for the next sweep.